**What does a good avatar-plus-product edit prompt for `nano-banana-2` look like in QuickDesign?**

The QuickDesign skill gives Claude this example for UGC (creator-style) ads, where `@Image1` is the creator's selfie and `@Image2` and `@Image3` are product shots:

```
Edit @Image1: add a beige low-top sneaker matching @Image2 / @Image3 exactly
in her right hand, held at chest level with the side profile facing the lens.
Keep her face, hair, outfit, jewelry, the room, and the lighting unchanged
from @Image1. Replicate the sneaker's stitching pattern, suede toe, and
gum sole pixel-faithfully from @Image2 and @Image3 — do not invent details.
```

It has three parts. The opening names the product, ties it exactly to the product references and says how it is held. The middle lists what stays unchanged from `@Image1`. The ending asks for the product's details to be replicated pixel-faithfully and closes with "do not invent details."